A Java developer building a translation-order system for a law publisher can't tell what the app is exchanging with Claude while it works through tool calls, and is about to put a proxy in front of the traffic just to read it.

The SDK can report this itself. The app uses the tool runner (the beta helper that runs tools and loops for you), and the Java, Python, and TypeScript SDKs for the Claude API read the `ANTHROPIC_LOG` environment variable. Setting it turns on SDK logging, which includes request and response detail:

```bash
export ANTHROPIC_LOG=info

# more verbose output
export ANTHROPIC_LOG=debug
```

A colleague maintaining a sibling service in C# gets nothing from the same setting. The C#, Go, Ruby, and PHP SDKs don't read the variable.